**Clearing leftover secrets from a Managed Agents database or secret manager**

Secrets you thought were retired can linger in the database or secret manager behind self-hosted Claude Managed Agents. Archiving on a release earlier than 0.20.0 doesn't guarantee that they are gone, so deletion is the step to take, on either side of the upgrade to 0.20.0. The items to delete are any vaults or credentials that were archived before 0.20.0.